Elena, a product analyst, tries `/schedule` in Claude Code and finds it unavailable. Her claude.ai connectors are missing too. An engineer set up her machine earlier with the company's own credential configuration.

Those features need a claude.ai login. While an Anthropic profile (a named credential configuration file) or Workload Identity Federation variables supply the credential, Claude Code doesn't offer features such as claude.ai connectors and `/schedule`. Switching back takes three steps:

1. Stop using the profile or federation variables that supply the credential, for example by unsetting `ANTHROPIC_PROFILE` in her shell and removing it wherever else it is set.
2. Restart Claude Code.
3. Run `/login` and select the claude.ai account.

Afterwards she runs `/status`. A `Profile` row that is still there means another profile or federation variable remains, and she repeats the steps for it.